**Most of my transcripts are Claude Fable 5.1's own long explanations. Can a client-side compaction summary cut those harder than the user's messages?**

Yes, within a limit. The recommended prompt for client-side compaction, where your application condenses the history, ends by treating the two speakers differently:

```text
Weight the two voices differently: keep what the user said, asked for, shared, or established carefully and close to their own words; your own explanations and reasoning can be condensed much further, to what they concluded or produced — as long as nothing in the six items above is dropped.
```

The six items are problems and their handling, approaches considered, decisions and constraints, current state, open matters, and hard-to-reconstruct details. Those must be complete even if the summary grows. A long explanation from Claude Fable 5.1 can shrink to its conclusion, but a rejected option mentioned inside it survives, along with the reason for rejecting it.